**How do I get self-hosted Claude Managed Agents? I can't find a sign-up button.**

You request access to self-hosted Claude Managed Agents by contacting your Anthropic account team.

Before you write to them, consider whether your company already has it. If you belong to a Claude Console organization that has been granted access, sign in to the Claude Console at https://platform.claude.com and switch to that organization. Then reload the self-hosted documentation page you were viewing. When none of your organizations has access, the Anthropic account team is the place to send the request.